**`MAX_TOOL_TURNS` and `SYSTEM_PROMPT`**

`MAX_TOOL_TURNS` limits how many rounds of tool calls a single query can go through in the TypeScript Model Context Protocol (MCP) client tutorial, and its value is 10. `SYSTEM_PROMPT` holds the instruction sent to Claude, which asks it to act as a helpful assistant and use tools where they help. Both are declared in `index.ts`.

```typescript
const MAX_TOOL_TURNS = 10;
const SYSTEM_PROMPT =
  "You are a helpful assistant. Use the available tools when they help answer the question.";
```